**Q: I assumed the report-builder skill in Anthropic's Small Business plugin pulls my numbers first and then saves the finished report. Is that how it works?**

The order is the other way around. The report-builder skill, published in the GitHub repository anthropics/knowledge-work-plugins, resolves every report to a "report spec" before any data is pulled. A report spec is a structured definition of the report: its name, how often it runs, the period it covers, what it compares against, how it is grouped, and each metric with its formula and data source. The spec is what gets saved, and it is what makes a report repeatable, since it records how each number is calculated and where the data comes from.